**Worked example: one test of the launch-your-agent skill**

The CLAUDE.md file in the anthropics/launch-your-agent repository prescribes a testing routine for its Claude Code skill, which builds agents on Claude Managed Agents. The following hypothetical test applies it.

The tester works inside a scratch directory of the form `test-runs/run-NN/`. That space is gitignored and safe to delete, and using it keeps the generated `./my-agent/` folder from polluting the repository root. The skill is started with its trigger, using either the project copy or the installed copy:

```
/launch-your-agent
```

Suppose the tester asks for a recurring report, and the kickoff text drafted for the scheduled deployment contains a literal calendar date. That breaks a project rule. In a Claude Managed Agents scheduled deployment the `initial_events` are replayed word for word, which is why CLAUDE.md requires relative dates in kickoff text and forbids literal ones.

Every friction point or missing instruction met during a test gets logged, so the tester records this one. Test-run logs and outstanding follow-ups belong in `CLAUDE.local.md`, an untracked file, and stay out of CLAUDE.md.

The close-out is exercised with the companion skill:

```
/wrap-up
```

The fix itself goes into SKILL.md or its references in the repo copy, which is the source of truth. After that edit, the tester re-syncs the repo copy to `~/.claude/skills/`, so that the installed version matches.